Every Monday, a project manager explains the same thing to her AI assistant: which documents to read before a meeting and how the prep should be laid out. Her team keeps its work in Notion, and she wants to stop repeating herself.

Notion's Meeting Intelligence skill addresses this kind of meeting prep. A skill is a set of reusable instructions that teaches Claude a workflow. As Anthropic describes it in "Extending Claude's capabilities with skills and MCP servers" (December 2025), Meeting Intelligence defines which pages to search, how to structure outputs and what sections to include.

The skill works with a Notion MCP server, a Model Context Protocol connection that searches, reads and creates pages. The connection supplies access to the workspace, and the skill holds the instructions that she would otherwise re-explain each time.